**`mcp-remote` for testing MCP apps in Claude Desktop**

`mcp-remote` is the wrapper that version 0.1.0 of Anthropic's build-mcp-app skill uses to connect a local HTTP MCP server to Claude Desktop. The skill states that current Desktop builds still require the `command`/`args` config shape and have no native `"type": "http"`. Forcing the `http-only` transport keeps the SSE probe from swallowing widget-capability negotiation.

```json
{
  "mcpServers": {
    "my-server": {
      "command": "npx",
      "args": ["-y", "mcp-remote", "http://localhost:3000/mcp",
               "--allow-http", "--transport", "http-only"]
    }
  }
}
```